A score from 1 to 5, the key requirements compared with one's resume, and a direct verdict of apply or skip: these are what a job seeker gets back after pasting in a job posting, so that the question of fit is answered ahead of any application. The Claude marketplace plugin whose listing describes this match check is Recruiter BFF.